A warehouse operations lead keeps her shift schedule open all day and needs a row corrected. She would hand the fix to Claude, but she wants a say before it acts and doesn't want to stop working while it does.

Claude's expanded interactive connectors, announced by Anthropic on November 10, 2026, cover both concerns where the tool's connector supports them. An interactive connector brings a connected tool's own live interface into Claude. With the tool open there, a user can ask Claude to make changes to a page, row or file that they have open.

The lead approves Claude's actions the same way she approves a connector's actions, so the approval step is a familiar one. Changes appear in the tool as Claude makes them, which lets her keep working in the schedule right alongside it.